Several times an hour, a data engineer called Lucía retyped the same long test command inside Claude Code. She had resorted to keeping it in a notes app and pasting it in each time.

Claude Code 2.1.14 (January 20, 2026) added history-based autocomplete in bash mode, the mode entered with `!` for shell commands. Typing part of a command and pressing Tab completed it from the bash command history.

For Lucía, that meant typing only the opening of a command she had already run:

```text
!pytest tests/pipe
```

A press of Tab then filled in the rest from her history. Since the completions came from the bash command history, the feature suited commands she ran repeatedly, and the notes app was no longer part of her routine.